**Review cards: environments, networking and custom tools in Claude Managed Agents**

In these cards, `agent_toolset_20260401` is the prebuilt toolset of Claude Managed Agents, and its web tools are `web_search` and `web_fetch`.

**Card 1. In a `cloud` environment, where does a `bash` command execute?**
On the session's container, run by Anthropic. The file tools run there too, while the two web tools run on Anthropic's servers.

**Card 2. What does a `self_hosted` environment require from the developer?**
A worker that supplies and runs the file and bash tools of the toolset.

**Card 3. Does that worker also perform web searches and URL fetches?**
No. Anthropic's servers run `web_search` and `web_fetch` in `self_hosted` environments, just as they do in `cloud` environments.

**Card 4. Which `networking` choice on the environment restricts the web tools?**
Only `limited`. The other choices leave them unrestricted, which is the reason to list both tools explicitly in the toolset's `configs` (its per-tool overrides) and to set `enabled: true` only on those the job needs.

**Card 5. Networking is `limited`, `web_fetch` is enabled, and the target sites are known. Where are they listed?**
In two places: `allowed_domains` on the web tool, and `allowed_hosts` on the environment.

**Card 6. A custom tool is one that the developer's application runs. What happens when the agent calls it?**
An `agent.custom_tool_use` event arrives from the agent. The application inspects the event's `evaluated_permission`, and for an allowed call it runs the tool and answers with a `user.custom_tool_result` event.